Volunteers at a neighbourhood lending library want an assistant that finds out whether a drill is on the shelf, weighs the answer, looks for an alternative, and still remembers its logic when the borrower replies. The developer wants working code to start from.

Anthropic's example "Build an agent that thinks across tool calls" matches this closely. It builds a small inventory agent in which Claude reasons between one tool call and the next and carries that reasoning from one conversation turn to the following one. A tool call is Claude's request for the application to run something, such as a shelf lookup.

While adapting it, the developer returns each assistant turn to the Claude API exactly as received, with its `thinking` and `redacted_thinking` blocks. Saving the reasoning as text and rebuilding it won't work, since a thinking block can't be written by hand and needs its original signature.